**Q: We have an MCP server on `@modelcontextprotocol/sdk`. I gather mcp-builder keeps a separate guide for that, with the migration material in the v2 guide. Correct?**

Correct. Anthropic's mcp-builder skill has a TypeScript Implementation Guide (SDK v1) for existing `@modelcontextprotocol/sdk` projects. Its TypeScript Implementation Guide (SDK v2), written for `@modelcontextprotocol/server`, holds a v1 → v2 translation table, migration steps and a quality checklist.

For building MCP (Model Context Protocol) servers, the v2 guide also covers project setup and the server factory, and tool design with Zod 4 schemas. It gives a complete example serving stdio and Streamable HTTP plus bearer auth, treats resources, prompts and notifications, and supplies a self-check script to verify the built server.